For reading through a very large legacy codebase, Miriam relied on Sonnet 4.5 with 1M context on her Max plan. In February 2026 she learned that this option was going away and wondered whether she would have to split her work into smaller pieces.

She did not have to give up the large window. Claude Code 2.1.49 (February 19, 2026) announced that Sonnet 4.5 with 1M context was being removed from the Max plan in favor of Sonnet 4.6, which had gained 1M context. The announcement concerned the Max plan and asked users to make the switch themselves in the model picker:

```text
/model
```

Miriam typed `/model` in Claude Code, chose Sonnet 4.6, and carried on with a 1M context window.